Computer use is a Claude API tool that lets Claude work with a desktop environment by viewing screenshots and issuing mouse and keyboard actions. It belongs to the client-side tools, meaning the work happens on your side: your application supplies the desktop and carries out each action Claude asks for. Anthropic's part is to process the screenshots and action requests in real time. It does not host the environment, and it does not retain that data.